**Pressed Cmd+K and now half of the Claude Code interface is blank. I thought `Ctrl+L` was for wiping my prompt text, so what redraws the screen?**

`Ctrl+L` is the key you want. Claude Code 2.1.83, released March 25, 2026, made `Ctrl+L` clear the screen and force a full redraw, and it recommended the shortcut for exactly your case: recovering when Cmd+K leaves the UI partially blank.

Clearing what you have typed is a separate action. In that release the ways to clear prompt input were `Ctrl+U` or pressing Esc twice.